To keep a TypeScript file in the email-agent demo's listeners folder without having it treated as a listener (a script run on email events), start its name with `_`. The demo, part of Anthropic's claude-agent-sdk-demos repository, only picks up files that end in `.ts` and lack that leading underscore. The rule is applied by `ListenersManager.loadAllListeners()`, which empties the existing set of listeners before rescanning the directory and hands back the resulting configs:

```typescript
const configs: ListenerConfig[] = await listenersManager.loadAllListeners();
```